The `via` attribute belongs to `doc-quote`, the html-plan block that shows a request in the requester's own words (html-plan is a plugin in anthropics/claude-plugins-community on GitHub). It accepts one of seven values: `prompt`, `slack`, `github`, `doc`, `email`, `meeting` or `transcript`. In the example from the skill's blocks reference, quotes sit together inside `<details class="thread">`, under a `<summary>` that starts with "Why".

```html
<details class="thread"><summary>Why · 2 requests</summary>
  <doc-quote via="prompt" from="the user">add send later to the composer… it must never go out early</doc-quote>
  <doc-quote via="github" from="dana" at="2026-03-02" href="https://…">…</doc-quote>
</details>
```